About 90 days is a common lifetime for a refresh token in one of Zoom's OAuth flows, though the Zoom plugin's OAuth flows guide says the duration varies. While that refresh token is still valid, the app can refresh its tokens. Each user holds an individual pair of access and refresh tokens, because each one grants access to their own account. The flow with these properties is User Authorization OAuth, whose grant type is `authorization_code`.